A hobbyist built a small extension that changes how Claude Code behaves, and two friends want it. He has been pasting them a long chat message of steps, and his repository says nothing about installation.

His extension is a mod, meaning a plugin that modifies deeper Claude Code behavior; Claude Mods were added in version 2.1.287 on October 1, 2026. The feature that helps him share it is the built-in `plugin-authoring` skill. Claude Code 2.1.290, released on October 5, 2026, improved this skill so that Claude gave the one command another person runs to install a mod you made, and wrote that command in a README's install section.

On 2.1.290 or later, which `claude --version` confirms, he can ask Claude how someone else installs his mod. He then sends his friends that single command or points them to the README's install section.